Passed to `anthropic.NewClient`, `option.WithMaxRetries()` sets the retry count for all requests from that client, and a value of `0` disables retries. Passed after the params of a single method call, it overrides the count for that request. The Anthropic Go SDK uses 2 by default. Below, the client has retries turned off while one Messages call is allowed five.

```go
client := anthropic.NewClient(
	option.WithMaxRetries(0), // default is 2
)

client.Messages.New(
	context.TODO(),
	anthropic.MessageNewParams{
		MaxTokens: 1024,
		Messages: []anthropic.MessageParam{
			anthropic.NewUserMessage(anthropic.NewTextBlock("What is a quaternion?")),
		},
		Model: anthropic.ModelClaudeOpus5_6,
	},
	option.WithMaxRetries(5),
)
```